An architect comparing Model Context Protocol (MCP) SDKs sees one described as Tier 1 and another as Tier 2. She wants to know whether those labels reflect anything measured before she recommends a library to her team.

They depend on conformance tests, which are executable checks of the specification's normative requirements. As SEP-2484 (created 2026-03-27) describes it, the MCP SDK Tiering proposal SEP-1730 requires a 100% pass rate for Tier 1 and 80% for Tier 2. An SDK passing 90% of the suite would therefore clear the Tier 2 pass rate but miss the Tier 1 rate.

The percentages are only as meaningful as the suite they measure against. If the suite falls behind the specification, an SDK could be "100% compliant" while missing major features. SEP-2484 counters this by requiring conformance scenarios before in-scope Standards Track proposals reach `Final`.